Before it can reach Gmail, the Accounting Email Listener (the Python script in the email-agent demo of the anthropics/claude-agent-sdk-demos repository) needs two things from a Google Cloud Console project. First, the Gmail API has to be switched on, which is done by searching for it in "APIs & Services" > "Library". Second, an OAuth client ID with the application type "Desktop app" has to be created in "APIs & Services" > "Credentials". The downloaded credentials are sensitive, so keep them out of version control; they belong in the email-agent directory under the name `credentials.json`.